**`sandbox.autoAllowBashIfSandboxed` in Claude Code auto mode**

The `sandbox.autoAllowBashIfSandboxed` setting stopped approving sandboxed Bash commands in auto mode with Claude Code 2.1.345 (December 10, 2026). Auto mode started checking those commands like any other Bash command. The release had a second effect on permissions: an ask rule covering all of `Bash` began to ask for sandboxed commands too.